Having fields isn't enough for a Java class to describe JSON for Claude structured outputs; at least one field or getter must become a schema property. Both classes below yield none, so the Claude Java SDK raises a validation error for each.

```java
static class Empty {
}

static class Hidden {
    private String label;
}
```

`Empty` has no fields or getters. `Hidden` has only a non-`public` member without the Jackson annotation `@JsonProperty`. A third way to fail is to exclude all `public` members with `@JsonIgnore`.